**Phrasing requests to the Blackbaud connector**

The Blackbaud connector in Claude responds to natural-language requests about Raiser's Edge NXT fundraising data, so users can ask naturally, as if asking a colleague. Multiple requests can also be combined when that is helpful. For instance, one message could ask Claude to show a donor's profile and also to list that donor's gifts over the past year.